**Q: My understanding is that if I swap an ingredient halfway through, Gambit Robotics' device adjusts without making me start over. True?**

That's right. Anthropic's case study says that in Gambit's kitchen device, Claude updates the plan without restarting when users swap ingredients, change doneness preferences or go out of order. Throughout the session it keeps the full picture in context: the recipe, prior steps, elapsed time, user preferences and what just happened. It also watches the stove using vision and thermal data and adjusts its guidance to what is actually going on. When something is unclear during a Gambit session, Claude pauses or asks instead of guessing.